**Q: Standard CSV columns for cell counting when flattening ASM?**

The instrument-data-to-allotrope skill in Anthropic's Bio-Research plugin lists ten columns for cell counting in its guide to converting hierarchical ASM JSON into flat tables:

```
sample_id, viable_cell_density, viable_cell_density_unit, total_cell_count,
viability_percent, average_cell_diameter, average_cell_diameter_unit,
analyst, measurement_datetime, instrument_serial_number
```

The set opens with `sample_id`. Viable cell density and average cell diameter each take two columns, one for the value and one ending in `_unit`. The columns `total_cell_count` and `viability_percent` have no separate unit column. The last three, `analyst`, `measurement_datetime` and `instrument_serial_number`, are metadata, which the skill repeats on every measurement row.